The gap-surfacer skill in Anthropic's regulatory-legal plugin (claude-for-legal repository) reads two kinds of settings, the gap-response owners and the escalation path, from `~/.claude/plugins/config/claude-for-legal/regulatory-legal/CLAUDE.md`. Claude is told to bring up configuration only when a value it needs is empty or still reads `[PLACEHOLDER]`. For a completed setup the instruction is short: "Say nothing about config when the values are populated."